`new_tab`, `switch_tab`, `close_tab` and `list_tabs` are the tab-management members of the Claude API's browser use tool (`browser_toolset_20260801`), and their successful results consist of a `browser_state` block. On all other members this tab report is optional. Send it when the set of open tabs changed, when a different tab became active, when a tab's title or URL changed, or when there are `state_changes` (side effects such as opened tabs and downloads) to report. Whenever the block is sent, `tabs` must list every open tab, including the ones that did not change.